**Sorry if this is basic, but I want a plain JSON `true` or `42` for a Claude API request in Java. Do I write it out as text and have the SDK parse it?**

Hand over the Java value itself. In the Anthropic Java SDK, the class `com.anthropic.core.JsonValue` represents a raw JSON value, and its `from(...)` method is the most straightforward way to create one. A Java boolean produces a JSON boolean, a number produces a JSON number, a string produces a JSON string, and `null` produces a JSON null.

```java
import com.anthropic.core.JsonValue;

JsonValue nothing = JsonValue.from(null);
JsonValue flag = JsonValue.from(true);
JsonValue count = JsonValue.from(42);
JsonValue greeting = JsonValue.from("Hello World!");
```

`JsonValue.from(42)` is therefore the number, while `JsonValue.from("42")` is a string.